**Claude Code MCP output cap?**

Is it the same 150,000 characters as on the web? Can it be changed?

**Answer:** No, it's a different limit, and yes, it can be changed. In Claude Code, the maximum size of a tool result from an MCP (Model Context Protocol) server is 25,000 tokens, and `MAX_MCP_OUTPUT_TOKENS` is the setting that changes it. The figure of roughly 150,000 characters that you're thinking of applies to claude.ai and Claude Desktop. Note the units when comparing the two: Claude Code counts tokens, while claude.ai and Claude Desktop count characters.